Every Monday a summary from Claude appears in a customer support team's Slack channel. The colleague who requested it has moved to another department, nobody reads it now, and the team lead has been muting the threads one by one.

The post is standing work in Claude Tag, the Slack integration available in beta on Team and Enterprise plans, in which Claude can schedule follow-ups and check in on its own. The team lead can deal with it directly in the channel by asking:

```
@Claude what triggers do you have set up here?
```

This question lets her see the standing work for that channel and turn it off. It works in any channel where Claude Tag operates. The organization-wide list of tasks sits on the Activity page in Organization settings, which only Owners can open, so asking in the channel is the practical route for a team lead.